A job that calls the Admin API for a Claude Enterprise organization gets `403 Forbidden` if its key lacks a scope that an endpoint needs. A check made right after moving the job to a fresh key can catch that while the previous key still exists. Switching and checking that calls succeed is the second step of Admin API key replacement, for Claude Console and Claude Enterprise keys alike, and deletion comes afterward.